Anthropic's AI-native SDLC playbook names three example subagents, the scoped Claude Code helpers that run inside one session with their own context window and tool limits. The code simplifier strips needless complexity after the main agent finishes. The verifier runs the app and checks behavior. The researcher explores the codebase and reports back without flooding the main context. All three are offered as cases of a repeated job turned into a definition in `.claude/agents/`.